Dana runs a landscaping company and told her business assistant weeks ago how she likes to receive reports. Now she asks for her quarterly estimated tax summary and wonders whether she will have to explain her format again or end up with a raw text file.

She should not have to. The tax-season-organizer skill in Anthropic's small-business plugin (GitHub repository anthropics/knowledge-work-plugins) tells Claude to deliver the quarterly estimate or the 1099 package in the owner's stored output preference. That preference lives in the `Output preference` field of the `## Business context` block, and reading it follows a shared style guide rule, `../../shared/artifact-style.md`. The instruction is explicit on one point: "never default to a markdown file." Markdown is one of the formats an owner can choose, but Claude is not supposed to fall back on it by habit. Dana's saved choice decides the form of her tax prep material.